To receive a refund and have upcoming Claude invoices reflect a tax exemption, a nonprofit needs to send in one document: its tax exemption certificate. The channel for submitting it is Anthropic support. This is the tax exemption process for customers of Claude for nonprofits on Team or Enterprise plans.